**Q: I'm an owner on a Team plan and can't find any Built-in browser option in Organization settings. Is it Mac-only or something?**

It isn't limited to Mac. The Claude Cowork built-in browser, a browser inside the Claude Desktop app that Claude uses for web tasks, works on macOS, Windows, and Linux, where it is in beta. People can also use it from Cowork on web or mobile while their desktop app is online. A missing setting can be explained by the gradual rollout: the Built-in browser option may not show up in Organization settings until the rollout has reached your organization.